A banker is converting a chief executive's interview notes into slides for a sale process. Many sentences begin with "We think...", and he is unsure whether to leave them that way.

The IB Terminology Reference says to avoid first-person phrasing in investment banking (IB) materials. The reference belongs to the ib-check-deck skill of the pitch-agent plugin in the GitHub repository anthropics/financial-services, published by Anthropic. It offers two ways to rewrite "We think...": use "Management believes..." or use the passive voice. A note such as "We think demand will recover" can become "Management believes demand will recover", which names whose view it is. The banker can also recast the sentence in the passive so that no first-person subject remains.